A developer writing a small wrapper library wonders how to tell the Claude API which of the organization's encryption key records to edit. Her first draft puts the record's identifier in the JSON body and uses the friendly name as a fallback.

The identifier belongs in the URL. The beta Update External Key endpoint, which partially updates an external key config (an organization's CMEK record), has one path parameter:

```
POST /v1/organizations/external_keys/{external_key_id}
```

`external_key_id` is a string holding the ID of the External Key, with a maximum length of 2048. An example ID is `ekey_01SDCCSbTxrXDpWc1phhtcfK`. Her wrapper can check that length limit before sending. The endpoint also accepts an optional `anthropic-version` header, a string such as `2026-10-21`. The body is reserved for the fields being changed: `display_name`, `geo` and `provider_config`.